A news publisher's fact-checking agents have misbehaved since an upgrade, and the operations lead has decided to return to the previous version. She can't tell whether that version will work with the database as it is now, and she fears that a wrong guess will damage it.

Self-hosted Claude Managed Agents offers two rollback methods. A redeploy runs the old release on the migrated database and keeps every record. A restore brings back the backup and loses whatever was written since that backup started.

When the right choice is unclear, try the redeploy first. An old release that refuses the migrated database doesn't alter it, so the restore option is still open afterward. If the old release accepts the database, she keeps all the records. If it refuses, she moves on to restoring the backup.